Docker Compose derives a project's name from its directory. For that reason, when you add an MCP tunnel stack for Claude Enterprise alongside one called `mcp-tunnel`, the folder containing `docker-compose.yaml` needs its own name. With Argo CD, the items to name are the Application and the namespace it uses. In either tool, the value to apply is the new install name, with `mcp-tunnel-3` as an example.